Camille, a research software engineer, keeps her lab's style guide in a folder beside her project and pulls it into the project's `AGENTS.md`:

```markdown
@../lab-shared/style-guide.md
```

Claude Code never asks her anything about it, and the guide's rules aren't followed.

An `@path` import of a file outside the working directory is an external import, and Claude Code handles it differently by file type. In a `CLAUDE.md`, Claude Code asks for approval of external imports when an interactive terminal session starts. In an `AGENTS.md` read through the **Project instructions** setting (v2.1.277 or later), there is no prompt, and the import loads only if external imports were already approved for this project.

Camille has never approved them, so the guide stays out. Copying it into the working directory removes the need for approval, since the import is then no longer external.